One call can wipe out an Agent Skill and every version it has in the current Claude Skills API, yet that same API answers with a 400 error if you target a Skill's single remaining version. In the second case the options are to upload a replacement beforehand or to delete the Skill itself. The beta does the opposite: it refuses Skill deletion with a 400 as long as versions exist, and it permits emptying a Skill completely. Beta behavior applies to requests that send the `skills-2025-10-02` header.